Tomasz has to put one slide in front of a city library board showing the ways to build a reading-recommendation agent with Claude. His draft lists three product names in no particular order, and a colleague says it explains nothing.

The fix is to rank the paths from most developer control to most work offloaded to Anthropic:

1. **Messages API**: the most control. The library's developers write the agent loop, the code that steers the model through its steps, and run their own tools and infrastructure.
2. **Claude Agent SDK**: the middle position. It provides the agent loop and tool execution in a process the library operates.
3. **Claude Managed Agents**: the most offloaded. Anthropic hosts the agent loop, tool execution and runtime.

Read from top to bottom, the slide shows the board that each step hands more of the implementation to Anthropic.